An administrator who wants one set of Claude Code rules to reach the terminal, the VS Code and JetBrains extensions, the Agent SDK, and possibly Claude Desktop's Code tab has a choice of block name in a Claude apps gateway policy. The legacy name, `cli`, is enforced in all of those places except that the Code tab gets only derived settings. The same settings can extend to the Code tab when placed under the recommended name, `code`, which needs gateway v2.1.296 or later, a `desktop` key in the policy, and setup on users' machines.